# Email to a Purchasing Colleague: Where and How Long Can We Run Claude Sonnet 4.6?

Hi Dana,

You asked three things before signing off on next year's cloud plan, so here they are in order.

**Where can we get it?** Anthropic offers Claude Sonnet 4.6 in six places:

1. the Claude API
2. Amazon Bedrock (bedrock-runtime)
3. Claude Platform on AWS
4. Microsoft Foundry
5. Claude Models on Google Cloud (Google managed)
6. Claude Models on Google Cloud (Anthropic managed)

**Would changing vendor mean changing the model's name in our code?** Only if Amazon Bedrock is involved. A model ID is the string that a request uses to select a model, and five of the six platforms use `claude-sonnet-4-6`. Bedrock uses `global.anthropic.claude-sonnet-4-6`, served on its `bedrock-runtime` endpoint through the InvokeModel and Converse APIs. Please don't treat the two AWS entries as one: Claude Platform on AWS takes the plain ID.

**How long will it be around?** The model was released on February 17, 2026, and its status reads "Active (legacy)". Retirement will come no sooner than February 17, 2027. That date is the earliest possible retirement and is not an announced shutdown day.

"Legacy" means that a newer model holds the Sonnet slot. Claude Sonnet 5.6 is the current one, and although our calls to Sonnet 4.6 still work, Anthropic suggests considering a move. The Sonnet 5.6 migration guide has a section on what changes for teams coming from Sonnet 4.6, and I'd like engineering to read it before we commit to a timeline.

Best,
Imran